Sam's CI step that lists leftover TODO comments used to finish in a minute. After he loaded a Claude Code mod that suggests a next step whenever Claude finishes, the step runs until someone cancels it.

The mod submits a prompt at the end of every turn, and each prompt starts another turn. A `claude -p` run that loads such a mod goes on until it is stopped by hand, unless the command has `--max-turns` or `--max-budget-usd`. Adding either flag makes the run end by itself:

```bash
claude -p "find the TODOs" --max-turns 5
```

At the limit, the mod's next prompt is refused instead of starting a turn, and the run ends. Those refusals begin with Claude Code v2.1.299.

When other people start the runs, the mod's author can't count on the flag, so the mod should stop submitting prompts once its work is done.